The operations director of a small architecture firm is the Primary Owner of its Claude Team organization. She switched on "Allow members to export their own data" for her staff, and they now see an "Export data" button in Settings > Privacy. Her own settings page still shows no such button, and she suspects a bug.

This is expected behavior. On Claude Team and Enterprise plans, the "Export data" button doesn't appear in a Primary Owner's personal settings. A Primary Owner exports the data of the whole organization instead, and does so from a different place: Organization settings > Data and privacy. Her staff use the personal button for their own chats, while she goes to Organization settings > Data and privacy and exports for the entire firm.